A dedicated profile such as `admin` is where privileged work belongs in `ant`, Anthropic's CLI for the Claude API. A profile is a named set of credentials and config, and its OAuth scope set rides on every token it mints. Day-to-day inference therefore goes on an unprivileged profile such as `default`. The `--profile` flag or the `ANTHROPIC_PROFILE` environment variable switches between the two, and `ant auth status` shows what the active token carries.